A team may want its automated engineering pipeline written down as code, free to run on whichever model or agent harness it picks, and connected to its existing tools and environments. Those three choices are what one Claude Marketplace listing offers under the heading "Customize your infrastructure". The listing belongs to Warp, which calls itself an open platform for both building and running cloud software factories.